**Can one page of an MCP list be private and the next public?**

No. A server implementing the Model Context Protocol (MCP), specification version 2026-07-28, may vary how long each page stays fresh by returning different `ttlMs` values, but it cannot vary who is allowed to share the cached pages. Once the opening page of a `tools/list` response is marked `"private"`, marking a subsequent page `"public"` breaks a MUST-level rule. The field that has to remain uniform over all pages of one list request is `cacheScope`.